A maintainer in the Model Context Protocol (MCP) project has a half-written proposal and a pile of prototype code on her laptop, and she wonders whether she has to wait for approval before giving the code a shared home. SEP-2133, the MCP extensions proposal created 2025-01-21 and now Final, says she need not wait. Any maintainer MAY create an experimental extension repository while the associated SEP (a formal MCP proposal) is still a draft, or even before one has been submitted. Such a repository sits inside the official modelcontextprotocol GitHub org and carries the `experimental-ext-` prefix, as in `https://github.com/modelcontextprotocol/experimental-ext-interceptors`. That prefix differs from the plain `ext-` prefix used for official extension repositories. Because SEP-2133 is a historical record, the current specification governs where later changes apply.